**Why replies and permission prompts appear in the same stream**

Watching `/events` on the example Claude Code channel server `webhook.ts` shows both Claude's replies and tool approval prompts, mixed in one stream. That happens because the `reply` tool handler and the permission request notification handler, though triggered by different parts of the system, both hand their text to one function, `send()`, which broadcasts it over `/events`. A channel is an MCP server connecting external systems to a Claude Code session; the feature is a research preview that Team and Enterprise organizations must switch on. The two TypeScript call sites are:

```ts
// in the reply tool handler
send(`Reply to ${chat_id}: ${text}`)

// in the permission request notification handler
send(
  `Claude wants to run ${params.tool_name}: ${params.description}\n` +
  `${params.input_preview}\n\n` +
  `Reply "yes ${params.request_id}" or "no ${params.request_id}"`,
)
```